**Two TypeScript helpers, two levels of safety**

Within one language, bad tool input may be blocked or may reach the tool's code, depending on how the tool was declared. For unbuffered input (`eager_input_streaming: true` on a streamed Claude API request), a TypeScript tool made with `betaZodTool` is validated before `run`, while one made with `betaTool()` is not. Among the other tool runner (beta) helpers, Python's `@beta_tool` blocks failing input provided the function's parameters are typed. PHP `BetaRunnableTool`, Java annotated classes, Go struct tags and Ruby `BaseTool` fall short of a full check.